**`media_type` for PDFs in the Claude API**

The `media_type` field sits inside the `source` object of a content block and identifies the format of the file being sent to Claude. For a PDF sent through the Claude API, its value is `"application/pdf"`. An image media type such as `"image/png"` belongs to image input and is replaced when the file is a PDF. The `source` part of a PDF's document block looks like this in Python, where `file_bytes` is the base64-encoded file:

```python
"source": {
    "type": "base64",
    "media_type": "application/pdf",
    "data": file_bytes,
},
```